**Connection tests and Claude Tag requests often name no groups**

A connection test sent to a Claude Enterprise Inference hooks endpoint comes without group information, and so do many requests from Claude Tag. What they share is a null user identifier in `actor.id`; every request like that lacks groups. A second cause is a lookup that Anthropic couldn't complete. In either situation the AI security server, which returns the allow or deny verdict, finds `actor.groups` set to null or omitted from the request body.